**Are `global.` model IDs treated differently during automatic switching?**

*We list a mix of `global.anthropic.` and regional Bedrock IDs in Claude Desktop on third-party (3P). I've read that regional IDs limit where the app falls back to. Do the global ones have a similar limit?*

They have no region or route limit. Work running on a `global.anthropic.` model can be moved to any ID in your `inferenceModels` list, regional ones included. That holds in both situations where Claude Desktop on 3P (20.10192.0 or later) switches models: when the model is overloaded, and when you take it off the list. Compare an overloaded `eu.anthropic.claude-opus-5`, whose work continues only on other `eu.anthropic.` IDs. The other selection rules still apply, such as the same-family requirement for a model that has left the list.